Rafael builds an MCP client for a logistics firm. He wants to check a tool before running it and to know how much to trust it, and he has hand-written both mechanisms. He asks whether the Model Context Protocol community has proposals on these topics.

Two SEPs, which are proposals to change the MCP specification, cover this ground. SEP-1862 is titled "Tool Resolution (preflight checks)" and was authored by @SamMorrowDrums. SEP-1913 is titled "Trust and Sensitivity Annotations", authored by @SamMorrowDrums and @rreichel3. Both had Draft status as of the MCP Tool Annotations Interest Group charter dated 2026-04-20, and both are on that group's initial discussion agenda. Because they were drafts, Rafael should treat them as proposals to follow and comment on. The Interest Group gives recommendations only, and any adoption happens through the SEP process.